**`browserState` (Python: `_browser_state`) and the API's tab rules**

`browserState` in TypeScript, or the `_browser_state` method in Python, supplies the state report of a driver for Claude's beta SDK browser toolset. The Claude API has rules for that report covering unique tab IDs, the number of tabs and having one active tab, and it rejects a report that breaks them. The SDK offers little protection: it never checks ID uniqueness or tab count, and it doesn't always check that one tab is active.